**Beta inventory: Enterprise Admin API key scopes that touch beta features**

Some teams track which of their integrations depend on beta features. On an Enterprise Admin API key, a scope is a named permission, and beta status can apply either to a whole API or to one action inside a scope.

*APIs and endpoints that are in beta*

- **Project tags.** These tags classify Claude Enterprise usage and cost. `read:project_tags` returns the organization's tags, the values listed for each tag, and the tags on each project. `write:project_tags` extends a tag's value list and sets or removes a project's tags. Private projects are within reach of both scopes.
- **IP allowlist.** `read:ip_allowlist` only views the list. `write:ip_allowlist` views it and can also replace it.
- **Connectors API.** `read:connectors` covers the connectors, what each custom role allows on them, members' requests, and blocks. Deciding a request or changing a block takes `write:connector_requests`.
- **Claude Code Managed Settings API.** It governs organization-wide versus by-group application, group order, each group's settings, and the defaults for everyone else. `read:claude_code_managed_settings` and `write:claude_code_managed_settings` apply only in the organization where the key was created.

*Single beta items inside a broader scope*

- `write:members` changes roles, removes members, and creates or withdraws invites. Its ability to sign a member out everywhere is the beta part. Group edits are separate and use `write:rbac_groups`.
- `read:compliance_user_data` reads chats, files, projects, artifacts, session transcripts, organization users, and group members. User preferences, which it also reads, are in beta. This scope and `read:compliance_activities`, which reads the Activity Feed, need the Compliance API to be on.